**I remember a caching saving of about 83% on Claude Sonnet 5. Why is the Claude Sonnet 5.5 number higher?**

The cache-read price is lower. Anthropic re-priced the recorded token counts of three Claude Sonnet 5.5 triage sessions, each a 40-request conversation over 20 issues with the 5-minute prompt cache and no pauses. At list prices as of October 12, 2026, a session averaged $0.51 USD, against $3.70 USD with every input token billed at the input price and output unchanged. That is a saving of 86%, or a factor of 7.3, at a cache-read price of $0.10 USD per million tokens. Priced at the launch cache-read rate of $0.20 USD per million tokens, the same sessions save 82%.